Both the last error from a failed span export and the reason an export was switched off are available in the Claude Console without opening any logs. Find the OpenTelemetry destination (the endpoint the Claude API sends spans to) and hover over its state. After a failed delivery the state reads **Failing** and the hover text is the error; for a destination that isn't receiving spans it reads **Disabled** and the hover text gives the reason. These states appear in the **Delivery** column.